After a one-line model change to Claude Opus 5.5, a dental lab's order entry robot fails on its very first request with a 400 error. The request still declares `computer_20251124`, the desktop control tool version the robot was built on.

The tool version is the cause. Some models accept only the `computer_toolset_20260801` toolset for computer use, the Claude Platform feature that gives Claude screenshot, mouse and keyboard control, and they return a 400 error for earlier versions. Claude Opus 5.5 on the Claude API is one such model.

The fix is to replace the earlier tool entry with the toolset, which needs no beta header:

```json
{"type": "computer_toolset_20260801"}
```

The robot's handler must then read the toolset's call format: `tool_use` blocks whose `name` is a member tool such as `left_click` and which carry `"toolset_name": "computer"`.